A product manager for a research assistant built on Claude Managed Agents keeps a spreadsheet by hand. It lists how many grading rounds each task needed, what the grader said, and how many tokens were used.

OpenTelemetry traces from the Claude API already hold these values, on the `anthropic.session.outcome_evaluation` span that the API emits for Managed Agents sessions. It describes an iteration that evaluates an outcome and carries:

- `anthropic.session.outcome.id`, a string with the ID of the outcome that the iteration evaluates.
- `anthropic.session.outcome_evaluation.iteration`, the iteration number as an `int`.
- `anthropic.session.outcome_evaluation.explanation`, the grader's explanation of the result as plain text. It is marked as a Content attribute.
- The four `gen_ai.usage.*` token usage attributes.

Grouping the spans by outcome ID and sorting by iteration number gives him the history of each outcome in order.